**As an auditor, I want to know where the hard limit sits for an agent in the deployment pipeline, and whether I can tell its actions apart from an engineer's.**

For its CI/CD play, Anthropic's AI-native SDLC playbook (August 2026) states the governing principle that the agent may act up to the production gate and cannot pass it. Three controls enforce this. Branch protection turns anything the agent writes into a PR, with no direct path to main. A production deploy hook blocks the release until a named release manager authorizes it. Per-environment permission tiers set how much the agent may do on the way to the gate. On attribution, each non-interactive run acts under the agent's own identity, so the pipeline log separates what the agent did from what the engineer who triggered it did.